**How to use compaction and context editing on a message thread**

Message threads (beta, Messages API header `message-threads-2026-08-12`) store a conversation on the server so that each continue request sends only new messages. They accept a narrow subset of context management features. These steps keep a request with `thread` valid.

1. **Drop compaction on demand.** Setting the `compaction` parameter alongside `thread` returns a 400. So does sending a `compaction` block that has a `signature`, a field that only compaction on demand adds. Its beta header, `compact-2026-09-04`, is still allowed on a thread, so a shared header list can stay as it is.

2. **Configure compaction at a token threshold in its one accepted form.** Use the `compact_20260112` edit, set `pause_after_compaction` to `true`, and supply no `instructions`. The setting defaults to `false`, so it must be explicit. Every other form returns a 400.

3. **Check the platform.** That form works on the Claude API, Claude Platform on AWS, and Claude in Microsoft Foundry. Claude Models on Google Cloud (Anthropic managed) offers threads but isn't among those three.

4. **Trim context editing.** Remove `clear_tool_uses_20250919`. If `clear_thinking_20251015` is present, give it `keep: "all"`, since a missing or different `keep` is rejected with a 400.

5. **Read the rejection.** Most unsupported requests fail with the code `thread_unsupported_request`. When `error.details.unsupported` is present, the value `context_management` points to context management or compaction. Other values point elsewhere: `cache_control` means over 4 breakpoints, `fallbacks` means the organization can't combine `fallbacks` with threads, and `hipaa` and `inference_hooks` name organization settings. Only one condition is named per error. If the value is unfamiliar, send the full conversation without `thread`.